**What would a Claude Code hook script that shortens test output actually look like?**

This Bash script, run as a `PreToolUse` hook with the `Bash` matcher, keeps only the last 100 lines. It requires `jq`.

```bash
#!/bin/bash
input=$(cat)
cmd=$(echo "$input" | jq -r '.tool_input.command')

# If running tests, keep only the last 100 lines
pattern='^(npm test|pytest|go test)( [^;&|<>`$#\\[:cntrl:]]*)?$'
if [[ "$cmd" =~ $pattern ]]; then
  filtered_cmd="$cmd 2>&1 | tail -n 100"
  echo "$input" | jq --arg filtered "$filtered_cmd" \
    '{hookSpecificOutput: {hookEventName: "PreToolUse", updatedInput: (.tool_input + {command: $filtered})}}'
else
  echo "{}"
fi
```

It reads the hook input with `input=$(cat)` and extracts `.tool_input.command`. When that command is `npm test`, `pytest`, or `go test` and fits the pattern, the script outputs `updatedInput` with `command` replaced by `$cmd 2>&1 | tail -n 100`. Any other command produces `{}`.